# Quote and Order Endpoints in the Zoom Commerce API, Compared

The Commerce reference in the partner-built Zoom plugin (anthropics/knowledge-work-plugins) sorts the Zoom Commerce API's 33 endpoint operations and 31 path templates into 8 tags. Quote is the largest tag with 6 operations. Order has 4, the same as Account Management. Deal Registration and Subscription have 5 each, while Billing, Platform and Product Catalog have 3 each.

Four actions exist in both the Quote and Order tags, with parallel paths and operation IDs:

| Action | Quote | Order |
|---|---|---|
| Create for a Zoom partner | `POST /commerce/quote` (`createQuote`) | `POST /commerce/order` (`createOrder`) |
| Preview delta metrics and subscriptions | `POST /commerce/quote/preview` (`createQuotePreview`) | `POST /commerce/order/preview` (`createOrderPreview`) |
| Get all for a partner | `GET /commerce/quotes` (`getAllQuotes`) | `GET /commerce/orders` (`getAllOrders`) |
| Get details by reference ID | `GET /commerce/quotes/{quoteReferenceId}` (`getQuoteDetails`) | `GET /commerce/orders/{orderReferenceId}` (`getOrderDetails`) |

The create calls produce a subscription quote and a subscription order respectively. In both tags the POST paths use the singular noun and the GET paths use the plural.

The difference lies in two PATCH operations listed under Quote. `PATCH /commerce/quotes/{quoteReferenceId}` (`updateQuote`) updates a subscription quote for a Zoom partner. Adding `/fulfillment` gives `PATCH /commerce/quotes/{quoteReferenceId}/fulfillment` (`provisionQuote`), which submits a subscription quote for provisioning. The four Order operations in the reference include no PATCH.